**Q: I corrected Claude in a DM last week and it saved the correction. Why does it not seem to apply when my teammates ask in our public channel? We're on Claude Tag.**

A correction that Claude saves in a direct message (DM) stays with you, so your teammates in the channel do not benefit from it. In Claude Tag, the place where you work decides where Claude keeps what it learns.

When Claude saves a correction in a public channel, it goes to the channel's notes. Claude draws on those notes for everyone in that channel, and its later replies there improve as a result. If the fix matters to the team, make the correction in the public channel so that Claude can save it there.